Before a quarterly review, an account manager needs to know what a client agreed to, how much of the service it has used, and which agreements are coming up for renewal. Her company's contracts live in Tabs, and she wonders whether an assistant like Claude can reach that information.

The Tabs MCP connector, which lets AI assistants query Tabs data through the Model Context Protocol, lists these contract tools:

- `contracts_get`
- `contracts_list`
- `contracts_billing_term_groups_get`
- `contracts_performance_obligations_get`
- `contracts_usage_get`

Three related tools sit alongside them: `commitments_get`, `commitments_list` and `renewals_list`. Going by their names, the set covers contracts, billing term groups, performance obligations, usage, commitments and renewals. She can put her questions in natural language once Claude is connected to Tabs.